**How long does my Inference hooks server have to answer a prompt check?**

With Inference hooks, available only to Claude Enterprise organizations, Anthropic calls your AI security server (the HTTPS service you run) and waits for an allow or deny verdict. Your administrator chooses the verdict timeout, anywhere from 1 to 10,000ms. The default is 5,000ms. Prompt frames and tool call frames, the requests that carry a prompt or a response's tool calls, both use that value.

Your scanning code doesn't get the full amount to itself. The budget spans the whole exchange: opening the connection, the TLS handshake, sending the request, and returning the response. A slow handshake therefore eats into the time you have left for inspection.